Developers who want a custom desktop video experience on macOS, who need to manage richer device, windowing and render scenarios on the desktop, or who must fit session controls into a native app architecture have a dedicated reference in Claude's Zoom plugin. Those three tasks define the scope of the macOS Video SDK overview, a platform skill stored as `skills/video-sdk/macos/macos.md` inside the plugin's directory. The plugin is partner-built, and its files are in the GitHub repository anthropics/knowledge-work-plugins.